Copied from another project, a dictionary of lowercase header names now rides along with every Claude API call in a dental-supply ordering assistant. One of those names happens to match a header that the client library adds on its own, spelled with different capitals. The developer assumes that the library's built-in value is protected.

In the `anthropic` Python SDK 1.x it is not. Header names are merged case-insensitively, and headers that the SDK sets itself take part in the merge. A later entry with the same name in any casing replaces the SDK's value, whether it arrives through `default_headers`, `extra_headers`, `with_options(default_headers=...)` or `ANTHROPIC_CUSTOM_HEADERS`.

Removal follows the same rule: `omit` removes a header by case-insensitive name, so the developer does not have to reproduce the SDK's capitalization. If the replacement was accidental, deleting that name from the copied dictionary ends the collision.